The "About" screen of an indie flashcard app credits each open-source library it ships, with the license name typed in by hand. Its entry for Claude's TypeScript SDK says MIT. The developer has just upgraded to version 1.0.0 and wonders whether any text on that screen has gone stale.

That entry has. The Claude client SDK and `ant` CLI versions released on October 21, 2026 were licensed under Apache 2.0 instead of the MIT License, so the line for TypeScript SDK 1.0.0 should read Apache 2.0.

The license change covered the whole set released that day: Python SDK 2.0.0, C# SDK 13.0.0, Go SDK 2.0.0, Java SDK 3.0.0, PHP SDK 1.0.0, Ruby SDK 2.0.0 and `ant` CLI 2.0.0. These versions also send API version `2026-10-21` by default and include breaking changes, so the app's code deserves a test run too.